**Q: I signed in to the `ant` CLI with `ant auth login`, and I can see only one of my Claude Console workspaces. I work in two. Can a single login cover both?**

It can't, because a token from an interactive sign-in is scoped to one workspace at most. The CLI stores each sign-in under a profile, so give each workspace its own named profile:

```bash
ant auth login --profile other-ws
```

Pick the second workspace in the browser, or pass `--workspace-id` to skip the picker.

This sign-in also makes `other-ws` the active profile, the one that commands use when they don't name a profile. To return to your everyday profile, such as `default`, run:

```bash
ant profile activate default
```

`ant auth status` confirms which profile and workspace are active.